Keep-alives for the 5-minute prompt cache, meaning `max_tokens: 1` requests that refresh an entry while a session waits, lose to the 1-hour cache duration when every turn follows a pause of 6 minutes or more. Anthropic measured the higher cost on Claude Sonnet 5, Claude Opus 5, and Claude Opus 5.5 through the Messages API. For Claude Opus 5.5 the extra cost depended on the length of the pause:

| Pause before every turn | Extra cost over the 1-hour duration |
| --- | --- |
| 6 minutes | 4% to 6% |
| 20 minutes | 9% to 10% |
| 45 minutes | 56% to 58% |